Embedded developer Soo-jin wants new hires to type `/doctor` in Claude Code and get her team's toolchain checklist. That name already belongs to the setup checkup that ships with Claude Code, so she assumes she must pick something clumsier.

The shipped `/doctor` is a bundled skill, a prompt-based skill included with Claude Code. An enterprise, personal, or project skill replaces a bundled skill of the same name, unless Claude Code reserves that name. She can commit her checklist as a project skill:

```text
.claude/skills/doctor/SKILL.md
```

After that, `/doctor` runs her version. The alias `/checkup` still runs the bundled skill, so the original remains reachable. To confirm that hers loaded, she runs `/skills` in a local terminal session and looks for `doctor`. That list omits bundled skills, so an entry there isn't the bundled one.